Before paying for many more tokens on a demanding, long-running coding or agentic job, check that your evals show an improvement. That test decides whether Claude Fable 5.2 should run at `xhigh` effort, one of the upper levels of the setting for how much the model thinks. Measurement matters because the benefit Anthropic observed on its internal coding evaluations was only a slight rise in scores, while token use grew by a lot.